Bundles that the API can't change form an exception within Claude Tag. A Bundle can give Claude access to GitHub repositories wherever it is attached in Slack, and an admin can normally manage its write access and read-only lists from the organization's own systems. For this subset of Bundles, the Claude Tag API (beta, Claude Enterprise organizations only) isn't able to make the change. They are edited in claude.ai, which is the one place where they change.